**What does `remote-settings-consent.json` record?**

*Is this a copy of my company's settings? It's in my `~/.claude` folder next to `remote-settings.json`.*

It's not a copy. `~/.claude/remote-settings-consent.json` stores a hash, kept per organization or per gateway, of the server-managed settings that need approval, such as hooks. The hash covers settings you approved as well as ones Claude Code applied without asking. The cached settings themselves are in the neighboring `remote-settings.json`.

As for lifetime, Claude Code's retention sweep, the cleanup of files older than `cleanupPeriodDays`, doesn't remove the consent file. Claude Code keeps it until you delete it.